**Forecasting question from a team lead:** Our Claude Managed Agents deployment will start roughly 30 sessions this month with the setting below. Is my worst case $20?

```json
{
  "budget": {
    "type": "limit",
    "max_list_cost": { "amount": "2000", "currency": "USD" }
  }
}
```

**Answer:** Your worst case is closer to $600. A deployment's budget (beta) gets copied onto every session the deployment starts, so each of the 30 runs has its own $20 cap (`"2000"` is in cents). Nothing in this setting bounds the deployment's cumulative spend. Allow a little extra too: the model request in flight when a session crosses its cap still completes, so a run can end a fraction past $20 at list rates.